**Q: I assumed Anthropic would just charge our card each month for our sales-assisted Claude Enterprise plan. Nothing was charged. Did something break?**

Nothing broke. By default, invoices on sales-assisted Claude Enterprise plans are not charged automatically to a saved card. Every invoice, both the seat invoice and each monthly usage invoice, is emailed to your organization's billing contact along with a secure payment link, and the payment terms appear on the invoice itself. Ask your billing contact to look for that email and pay through the link. If you want future invoices charged to a card automatically, your Anthropic account manager can arrange it; the card is then charged on the invoice date instead of at the end of the payment term.